An IAM OIDC identity provider for GitHub is a prerequisite when the Claude Security plugin's GitHub Action runs on Amazon Bedrock. OIDC (OpenID Connect) is how the workflow job signs in to AWS. If the AWS account already has such a provider, no new one is needed; otherwise one is created with provider URL `https://token.actions.githubusercontent.com` and audience `sts.amazonaws.com`. The job's IAM role then trusts that provider.